One agent in a contract review fails, the agent-written program deals with the failure, and the review continues to its end. In Claude Managed Agents (beta), failures like this can go unnoticed unless you have told the session's agent to report them. You can likewise guide that agent on how a workflow run (one execution of such a program) divides the work and reacts to a failing agent. The reporting matters because a run with handled failures can still finish as `completed`.